`None` in Python, `null` in TypeScript, and `-1` in Go are the sync interval values that disable memory support on an `EnvironmentWorker` for self-hosted Claude Managed Agents (beta). They go in `memory_sync_interval`, `memorySyncIntervalMs`, and `MemorySyncInterval` respectively. A worker configured this way neither downloads memory stores nor syncs them. Use the setting only when the worker's sessions attach no stores. Otherwise a session runs without its stores while its system prompt keeps describing them to the agent.